### Alert rules for the EFS status job

*Which readings deserve an alert besides an empty status, and what's the action for each?*

For a customer on Anthropic's Enterprise Frontier Safeguards (EFS), two results from the scheduled user profile check need a response:

- **Approval is `rejected`.** When `programs.efs.status` (`Programs.Efs.Status` in C# and Go) holds that value, move the customer's traffic off EFS.
- **A feature you rely on is `inactive`.** If your platform didn't remove the customer's eligibility mark, ask your Anthropic account team.

Branch on customer type before firing either alert. A customer who gets zero data retention (ZDR) instead of EFS follows the rules for stopping ZDR, which replace both responses above.